Beta is the status of keep-tail compaction everywhere it is offered: the Claude API, Amazon Bedrock, Amazon Bedrock (bedrock-runtime), Claude Platform on AWS, Claude Models on Google Cloud (Google managed) and Microsoft Foundry. The feature summarizes older turns and keeps recent ones word for word, and it works only on select models, with a list that depends on the platform. Applications opt in with the beta header `compact-2026-09-04`. Beta headers are how experimental features and new model capabilities are accessed before they become part of the standard API.